**ZDR and threshold compaction: compatible across the board, or is there fine print?**

Compatible, with one caveat. Threshold compaction, the beta Claude feature in which the API summarizes older context once input tokens reach a set threshold, is eligible for zero data retention (ZDR). The caveat is that restrictions apply to Covered Models, so eligibility should not be read as unconditional for every model. As for how the data moves, server-side compaction results are returned and round-tripped statelessly through the API response. The summary arrives in a `compaction` block, your client appends the response to its messages, and the block goes back to the API with the next request.